A platform engineer finds one parallel worker running on a model she didn't expect. Models are set in several places on her machine, and she can't tell which one won.

For Claude Code agent teams (experimental, enabled with `CLAUDE_CODE_EXPERIMENTAL_AGENT_TEAMS=1`), Claude Code picks each teammate's model from the first of these that applies:

1. The model the spawn prompt names for that teammate.
2. For a teammate spawned from a subagent definition, the definition's `model`, where `inherit` selects the lead's model.
3. `CLAUDE_CODE_SUBAGENT_MODEL`, when it's set to anything other than `inherit`.
4. The lead's current model.

If an installed mod sets a model in its `agent.spawn` hook, Claude Code uses that model in place of the first one. She should also check `CLAUDE_CODE_SUBAGENT_MODEL_FORCE=1`, which disables the first two entries, and any `availableModels` allowlist, which can cause a substitution.